**Which Claude model fits which session in Descript's Underlord**

Underlord, the AI agent in Descript's text-based video editor, has a model picker that includes all three Claude tiers. Descript positions them as follows.

**For most editing, start with the default.** Sonnet models are the default for most users. With the major Underlord updates that Descript shipped in January 2026, Claude Sonnet 4.5 became the default for self-serve users.

**When quality is the priority, Opus is the tier Descript points to.** It is intended for enterprise customers who prioritize quality, and the January 2026 updates gave those customers Claude Opus 4.6. In Descript's internal evaluations across 100+ real-world test cases, Opus 4.6 scored 13–23% above other leading frontier models on intent adherence, with matching advantages on quality. The relevant criterion, "Do What I Asked," measures how well a model translates creative intent into concrete editing actions. These results come from Descript's own tests.

**For fast, iterative sessions, Descript offers Haiku.**

**If the request is vague or about taste,** the company's experience favors Claude models. Aleks Mistratov, Descript's Head of AI Product, said: "We've found that Claude models do a better job converting very vague and high-level descriptions of taste into concrete edits that are holistically aligned with the user's intent." He added that this yields more polished final videos while requiring less direction from the user.

**What users have chosen.** Descript reported two related figures. Among models selected manually in the picker, two-thirds were Claude models. Counting defaults as well as selections, more than two thirds of Underlord users were on a Claude model.